`Error C2061: syntax error: identifier 'uint32_t'` is a compiler error that can appear in a Zoom Meeting SDK for Windows project. The troubleshooting checklist in the Zoom plugin (part of Anthropic's knowledge-work-plugins repository) ties it to include order. It says that `<windows.h>` should be the first include in every file and that `<cstdint>` should come immediately after it:

```cpp
#include <windows.h>
#include <cstdint>
```